**I print Claude's reply token by token in a Python CLI. How can I show a friendly note when the API is overloaded without hiding other failures?**

Wrap the whole stream, including the loop, in `try`. Catch `anthropic.APIStatusError`, deal with the one type you care about and re-raise the rest:

```python
client = anthropic.Anthropic()

try:
    with client.messages.stream(
        model="claude-opus-5-6",
        max_tokens=1024,
        messages=[{"role": "user", "content": "Tell me a story"}],
    ) as stream:
        for text in stream.text_stream:
            print(text, end="", flush=True)
except anthropic.APIStatusError as e:
    if e.type == "overloaded_error":
        print("\nOverloaded:", e.api_message)
    else:
        raise
```

The check uses `e.type` because an error sent inside a started stream has a status of 200 or none, so status-based branches miss it. The bare `raise` keeps other error types visible. The SDK doesn't retry once the stream has started, and this code needs the latest Anthropic Python SDK.